Dana runs a garden supply shop and wants help deciding what to restock, but she is unsure whether her records are good enough to work from. The inventory-planner skill in Anthropic's Small Business plugin (`small-business` in the GitHub repository anthropics/knowledge-work-plugins) has a reference file for this question, `data_sources.md`. It sets out where sales and stock data come from, namely Shopify, Square, NetSuite or CSV files, and what the data must contain before the inventory math can be trusted. Everything downstream depends on a list of required fields, such as the SKU, units sold by date and stock on hand. When Dana's data lacks a required field, the skill asks for it once and remembers her answer, so she does not have to supply it again.